How do you give an agent a list of capabilities from the command line without hand-assembling a bracketed list? A developer building an onboarding helper for accounting software has been gluing JSON fragments together with commas in a shell loop.

In the `ant` CLI for the Claude API, repeatable flags build the array. Each `--tool` appends one element, and `--event` behaves the same way. The developer writes one flag per tool, here the agent toolset plus a custom search tool with its input schema:

```bash
ant beta:agents create \
  --name "Research Agent" \
  --model '{id: claude-opus-5-6}' \
  --tool '{type: agent_toolset_20260401}' \
  --tool '{type: custom, name: search_docs, description: Search the documentation, input_schema: {type: object, properties: {query: {type: string}}}}'
```

The values use the CLI's relaxed YAML-like syntax with unquoted keys, and strict JSON is accepted too. Agents are in beta, which is why the command starts with `beta:`.